**Troubleshooting an upgrade of the Anthropic PHP SDK**

**Symptom: the SDK was updated, but requests still use the old Claude API version.**

Each Claude API request runs against an API version, and the PHP SDK uses the one that was current when its major version came out. An update that stays inside the same major version leaves the API version where it was. Check the installed version, and upgrade to a new major version to move forward.

**Symptom: the application needs API version `2026-10-21`.**

Version 1.0.0 is the earliest PHP SDK release that uses `2026-10-21`. An application on a release before 1.0.0 reaches that API version by upgrading the package.

**Symptom: PHPDoc types changed in a release that was not a major one.**

This is expected. The SDK follows semantic versioning (SemVer), and it treats improvements to PHPDoc type definitions as non-breaking. These definitions are annotations in comments and are non-runtime, so they can be refined without a major release.

**Symptom: while reworking setup code, it is unclear which class a cloud platform uses.**

The SDK has a dedicated client per platform. Amazon Bedrock uses `Anthropic\Bedrock\MantleClient` for `bedrock-mantle` and `Anthropic\Bedrock\Client` for `bedrock-runtime`. Google Cloud uses `Anthropic\Vertex\Client` when Google managed and `Anthropic\GoogleCloud\Client` (beta) when Anthropic managed. Claude Platform on AWS uses `Anthropic\Aws\Client` (beta), and Microsoft Foundry uses `Anthropic\Foundry\Client`.